Someone using Anthropic's claude-for-legal privacy-legal plugin might ask "do we need a PIA for this" or say "privacy review this feature". They might type "write a PIA" or begin a request with "privacy impact assessment for", or simply describe a new way data will be processed. All of these are stated triggers for the same skill, `pia-generation`, which drafts Privacy Impact Assessments (PIAs) in the team's house format.